**Decision guide: keep MP3 or move to PCM in the ElevenLabs and Claude voice assistant**

The voice assistant script in the ElevenLabs <> Claude cookbook (part of Anthropic's `claude-cookbooks` repository) can produce occasional brief pops, clicks or audio dropouts. Whether to act on them depends on your ElevenLabs tier and on how clean the audio needs to be.

**What causes the noise?** The script plays MP3 audio, the format that the ElevenLabs free tier requires. MP3 data is streamed in real-time chunks, and FFmpeg, which decodes it, occasionally receives incomplete frames that cannot be decoded. Three moments are typical: the start of streaming, when the first chunk may be too small; brief network delays; and the end of audio generation, when the final chunk may be partial.

**What does the script already do?** Its audio decoding logic uses a try-except pattern to skip chunks that fail. Errors stay out of the console, but a skipped chunk may leave a short gap that is heard as a pop or click.

**Stay on MP3** if you use the free tier and can accept minor artifacts. The cookbook treats popping as expected behavior with MP3 on the free tier. It states that playback continues normally, that the pops are usually imperceptible or minor, that the WebSocket connection remains stable, and that no functionality is lost.

**Switch to PCM** if you want the popping eliminated entirely. That takes two changes: upgrade to a paid ElevenLabs tier, and modify the script to use the `pcm_44100` format instead of MP3. The cookbook's reason is that PCM provides cleaner streaming without decoding issues.